Where a state has no consolidated provider manual, its Medicaid policy has to be assembled from HTML rule chapters and separate PDFs. The fraud-detection skill's checklist (`state-policy/STATES.md`, in Anthropic's healthcare plugin) notes two examples. Per-section HTML chapters numbered COMAR 10.09.xx, together with scattered MDH manual and fee-schedule PDFs, all reachable with the curl command-line client and no login, make up Maryland's policy. HTML chapters numbered OAC 5160-xx and ODM billing-guideline PDFs, with a browser required for `static/*` paths, make up Ohio's.